The `/disable` command in legal-builder-hub, a plugin from Anthropic's claude-for-legal GitHub repository, keeps a record of what it does. When it disables a community skill that was installed through the hub, it logs the action to a YAML file in the plugin's configuration directory:

```
~/.claude/plugins/config/claude-for-legal/legal-builder-hub/install-log.yaml
```

Logging is one of the command's three listed actions, alongside renaming `SKILL.md` and renaming the hooks file when the skill ships one.